**Working out which Slack channel a Claude Tag event is about**

Activity Feed events for Claude Tag name a channel or workspace by an agent ID starting with `cagt_`. Searching responses of the Claude Tag API, a beta for Claude Enterprise organizations, won't resolve it, because none of them contains that ID. The link lives in one event that places `agent_id` beside `slack_team_id` and `slack_channel_id`, where an empty channel field goes with a workspace. Provided the feed recorded it, that event is `ccr_agent_slack_binding_created`.